**Environment variables read by Claude Code GitHub Actions**

Claude Code GitHub Actions reads `ANTHROPIC_BASE_URL`, `ANTHROPIC_API_KEY`, and `ANTHROPIC_CUSTOM_HEADERS` from environment variables. This is how the action is routed through an LLM gateway, a proxy that an organization runs between Claude Code and the model provider. Put the base URL and credential in an `env` block on the action's step, as in this example for a gateway that reads `x-api-key`:

```yaml
steps:
  - uses: anthropics/claude-code-action@v1
    env:
      ANTHROPIC_BASE_URL: https://llm-gateway.example.com
      ANTHROPIC_API_KEY: ${{ secrets.GATEWAY_API_KEY }}
```

Remove any `anthropic_api_key` input from the step, since it overrides `ANTHROPIC_API_KEY`.